A graduate student is wiring up a research group's scheduling helper, and it has two parts running side by side. One part responds perfectly. The other does nothing and reports no error at all.

Both parts are Zoom Rivet modules in one runtime, and the Rivet troubleshooting guide in the partner-built Zoom plugin of Anthropic's knowledge-work-plugins repository calls this "Multi-module runtime conflicts". The symptom it gives is that one module works while another silently fails. It lists three checks:

- Every module uses a unique port.
- Event subscriptions target the correct module endpoint.
- Environment variables are not accidentally shared with the wrong module.

The student should write down the port each module uses and confirm no two are the same, then confirm each event subscription points at the endpoint of the module meant to handle it, and finally check which environment variables each module reads.